# Questions and answers: starting AI Fluency for Scientists (beta)

**What is this course?**
It is a structured program on Claude Academy that teaches how to approach one's work in an AI-fluent way. It carries a beta label.

**How much time does it take?**
Around 3 hours, spread over 40 lessons. A single lesson needs as little as 2 minutes and no more than 7.

**Is it mostly reading?**
No. The majority of the lessons are hands-on exercises that the learner performs in Claude.

**Will finishing it earn a badge?**
AI Fluency for Scientists (beta) has no completion badge.

**I work in a clinic, not a lab. Does it apply to me?**
Clinical scientists are part of the intended audience, alongside bench and computational scientists. The course targets people working in the life sciences.

**I have never used an AI tool. Is that a problem?**
No AI experience is needed.

**What does one of the exercises look like?**
"Try speaking out loud," a 5-minute lesson in the section on building good habits, introduces talking to Claude in place of typing. The learner talks through a work problem for two minutes and then sees what Claude does with it.

**Why would someone speak to Claude when they could type?**
Two situations suit it. One is wanting to get thoughts out of one's head as quickly as possible. The other is wanting to think out loud, much as one would in conversation with a colleague.